**Q: I'm tidying up the MCP schema and figured I'd drop `ListRootsRequest` from `ServerRequest` now that roots are deprecated. Any objection?**

Yes, SEP-2577 forbids that edit. This Model Context Protocol (MCP) proposal, created on 2026-04-14, deprecates Roots, Sampling and Logging, and it says that four union types referencing deprecated types MUST NOT be modified during the deprecation period. A union type lists the alternative types a value may take. The four are:

- `ClientNotification`, which includes `RootsListChangedNotification`
- `ClientResult`, which includes `CreateMessageResult` and `ListRootsResult`
- `ServerRequest`, which includes `CreateMessageRequest` and `ListRootsRequest`
- `ServerNotification`, which includes `LoggingMessageNotification`

These unions will be updated when the deprecated types are removed. Until then, `ListRootsRequest` stays a member of `ServerRequest`.